Three home-made functions keep a 3D-print farm's agent connected to its machines: one calls `check_printer` when the agent asks, one posts the answer back, and one reopens dropped connections. The developer is tired of maintaining them.

The session tool runner in the Python SDK for Claude Managed Agents covers exactly these jobs. It executes the custom tool calls that are allowed (a custom tool is one that the developer's own code runs), sends their results to the session, and reconnects.

```python
from anthropic import AsyncAnthropic, beta_async_tool

@beta_async_tool
async def check_printer(printer_id: str) -> str:
    return "idle"

client = AsyncAnthropic()
runner = client.beta.sessions.events.tool_runner(session.id, tools=[check_printer], max_idle=None)
```

The runner sits under the `client.beta` namespace and does its work in `runner.until_done()`. It should come from the latest SDK, since an older runner can execute a call that was denied. Confirmations and the agent's messages remain the job of the app's own event loop.